# Code Review: A Skill Version Cleanup Script for Microsoft Foundry

The bash script under review calls the Claude API's Delete Skill Version endpoint on Microsoft Foundry and prints the ID of the version it removed.

```bash
if [ ${#SKILL_ID} -ne 30 ]; then echo "bad skill id"; exit 1; fi

curl https://$ANTHROPIC_FOUNDRY_RESOURCE.services.ai.azure.com/anthropic/v1/skills/$SKILL_ID/versions/$VERSION \
    -X DELETE \
    -H 'anthropic-version: 2026-10-21' \
    -H "api-key: $ANTHROPIC_FOUNDRY_API_KEY" | jq -r '.id'
```

**The request itself is right.** Foundry authenticates with the `api-key` header, and the URL combines the Foundry resource name with the `/anthropic/v1/skills/...` path. No change is needed there.

**Remove the length check.** The author picked the number 30 arbitrarily. `skill_id` is a string that uniquely identifies the skill, and both the format and the length of IDs may change over time, so a fixed-length test can reject valid input.

**Read `skill_version_id`, not `id`.** A 200 response is a `DeletedSkillVersion` object with three fields:

```json
{
  "id": "id",
  "skill_version_id": "skill_version_id",
  "type": "skill_version_deleted"
}
```

The value the script prints is the Skill Version's unique identifier, the one that addresses the version in paths and pins it in references. In this object the `id` field is deprecated in favor of `skill_version_id`, which holds the ID of the deleted Skill Version. The two fields always have the same value, so switching leaves the output unchanged.

The revised script:

```bash
curl https://$ANTHROPIC_FOUNDRY_RESOURCE.services.ai.azure.com/anthropic/v1/skills/$SKILL_ID/versions/$VERSION \
    -X DELETE \
    -H 'anthropic-version: 2026-10-21' \
    -H "api-key: $ANTHROPIC_FOUNDRY_API_KEY" | jq -r '.skill_version_id'
```